An internal status board at a ski resort operator shows staff which lodge networks can reach the company's Claude Enterprise organization. It only displays ranges. The developer is asking the primary owner for a key and has to say what access it should carry.

An Enterprise Admin API key works with the IP allowlist endpoints of the Claude Admin API (beta) when it has one of three scopes:

| Scope | What it allows |
| --- | --- |
| `read:ip_allowlist` | Read the list |
| `write:ip_allowlist` | Read and replace the list |
| `read:org_audit` | Read the list and other organization data |

For the status board, `read:ip_allowlist` is the match, since it covers reading and nothing more. A key with `read:org_audit` could also read the list, but it opens other organization data too. Only a tool that changes ranges, such as one that adds a new lodge, needs `write:ip_allowlist`.